A crossword publisher drafts clues with the Claude API and tests two models, using a third model to grade the clues for fairness and wit. The results sheet multiplies all tokens by one price and folds grading into the total, so the two candidates look nearly equal in cost.

Two corrections apply. First, a row's cost is its recorded tokens priced at the rates of the model that row actually used, never a flat assumed rate. Cache rates belong in that calculation, and the price of a cache read differs by model. Second, the grading model is an LLM judge, and its cost is recorded separately in `judge_model` and `judge_usage`. Mixed into the total, the judge's spend can hide or dampen the difference between variants. Kept apart, the cost column shows what each candidate model spends on writing clues.